**Q: I assumed that when Anthropic's prior-auth skill finds no coverage policy for a request, the rubric forces it to pend the case. Is that so?**

Not quite, because the rule leaves two paths open. In Lenient Mode, the default policy in `references/rubric.md` of the Prior Authorization Review Skill in the anthropics/healthcare repository, the action for "Coverage policy not found" is "PENDING or continue". The reason listed is "May need manual policy research". It is the only row of the Lenient Mode decision table that offers a choice of action. Other problems, such as an unverified provider NPI or invalid codes, simply lead to PENDING. The skill's recommendation is a draft either way and requires human review.